**"Paused: out of budget" isn't always known**

A grading assistant for a university course has an agent mark hundreds of lab reports in the background. The developer prints "Paused: out of budget" whenever a pause is reported, and trusts that every pause gets reported.

Neither assumption is safe in Claude Managed Agents (beta). The job is a workflow run, an execution of an agent-written program that runs many agents, and `workflow_run.status_idle` tells you that it paused. Reaching the session's budget is one example of a cause, but the event gives no reason. A neutral "Paused" label is accurate.

A pause that follows an interrupt might not send the event at all, so silence doesn't prove the run is still working. For a budget pause, raising or removing the budget resumes the run, unless an interrupt paused it too.